**Who do I talk to when one linked organization flips from 200 to 404 on the Compliance API's Security posture endpoint and stays there?**

After several runs in a row of 404s from an organization that has returned a 200, involve a person, once. Start with someone who has access to the Security posture page, and ask whether the page was turned off for that organization. If it wasn't, contact your Anthropic representative. The organization might have been deleted, or your access, Security posture, or the endpoint might have ended for it. An organization that the endpoint does not serve is a different case: it returns a 404 on every run.